An admin who set a Slack workspace or channel separately in Claude Tag, and now wants it to follow its parent scope again, has two ways back. One is to open `Advanced` and return `Claude Tag version` to `Inherit`, which has to be done while the scope's enable switch is on. The other is found beneath that switch, where an "Inherited: On" or "Inherited: Off" byline reports the parent's value for as long as the switch hasn't been set by hand: the `Use inherited setting` link.